**Design note: why the ticket-summarizer stays on one Claude model**

*Proposal considered.* To lower spend on a Claude-powered ticket summarizer, add a cheap model that gathers context and hands it to the strong model that writes the summary. This arrangement is a multi-model topology, meaning a team of models sharing one task.

*Decision.* Deferred, and probably never built.

*Position in the search.* The team is running an eval-driven cost-reduction search, which looks for lower cost at equal or better quality on the app's own eval. Topologies come last in that search order, at Step 6. They are opened only after a task-shape preflight, a check on whether this kind of task could favor a team at all, and the usual outcome is not to adopt one.

*Evidence.* On representative benchmark evals, a single strong model at the right effort level came out ahead of every team shape in every measured comparison of cost against score. That result predicts what to expect. It still needs re-measuring on the summarizer's eval before it counts as a finding about this app.

*Why this shape is weak.* The proposal adds a helper next to a strong lead. Cheap tokens save money only by substitution, where the cheap model does the work in place of the strong one. They never save it by addition, since the lead spends roughly an order of magnitude in its own tokens to consume cheap help.

*Condition for reopening.* A future candidate is compared with the model×effort frontier from Step 2, the cost-score results reached by varying only model and effort. The question it must answer is whether it beats what the effort dial gives for free.